How a client authenticates for organization activity records depends on where it runs. Claude Platform on AWS and Claude Models on Google Cloud (Anthropic managed) rely on that platform's own credentials and base URL, with no key. A direct call to `api.anthropic.com` instead passes a key, here a Compliance Access Key, as a header:

```bash
curl "https://api.anthropic.com/v1/compliance/activities?limit=1" \
  -H "x-api-key: $ANTHROPIC_COMPLIANCE_ACCESS_KEY" \
  -H "anthropic-version: 2026-10-21"
```

That curl command fetches one entry from the Activity Feed of the Compliance API.